**How long is each part of the company background supposed to run in Anthropic's initiation report template?**

The equity research initiation report template in the initiating-coverage skill, part of the equity-research plugin in Anthropic's anthropics/financial-services GitHub repository, groups the company background under a section called "Company 101," which spans pages 8-19. Within it, Company History gets 2-3 pages and Management & Ownership gets 2 pages. Core Technology/Products is allotted 2-3 pages, and Customers & Distribution also gets 2-3 pages. Of those four parts, Management & Ownership is the only one with a fixed count rather than a range.